A Claude user with several projects can let one of them ask another a question and receive the answer, such as a Website launch project checking something with a Newsletter project. This capability, in which one project messages the user's other projects, arrived in beta on December 22, 2026, the date of the Claude changelog entry from Anthropic titled "Projects can now message each other." It is a feature of Projects and is meant for users who run more than one project.